**Do Balyasny's investment teams use Claude Fable 5 for everything?**

Not for everything. Charlie Flanagan, Chief AI Officer of Balyasny Asset Management, said in September 2026 that the firm's investment teams use Claude Fable 5 as their go-to frontier model for systematic and coding work. Other models remain part of the picture: the firm gives its teams guidance on when to use Fable and when to use another model, and that guidance is based on efficiency and cost. His description reflects practice at the time of the interview, which Anthropic published on September 17, 2026.